**All I've got is a pile of interview notes, tag lists and an equipment register. Can the Timebase Atlas plugin make anything of that?**

It can. The `domain-analyst` component of the Timebase Atlas plugin, listed on the Claude marketplace, turns source material about a domain into a structured Timebase Atlas domain summary. The inputs named in the listing are a description, interview notes, documents, tag lists, equipment registers and exports, so your three kinds of material are all covered. The resulting summary includes entity types. Another component in the plugin, `architect`, designs a domain ontology or shared library from a domain summary once that summary is confirmed.